From 60 hours down to 5 hours: that is the change in time to quality reported by Alex Halliday, CEO of the marketing content startup AirOps. Under earlier orchestration frameworks, which he called brittle, setup decisions sometimes forced full refactors, and changes meant rerouting LLM calls, updating schemas and handling orchestration configurations. His engineers now put their attention on output quality and the human-to-agent experience. The tool behind the shift was the Claude Agent SDK, with which AirOps reached production within weeks of its first prototype.